**Claude Cowork for compliance audit preparation**

Claude Cowork, in the Claude desktop app, can prepare scattered documents for a compliance audit such as SOC 2. Given a folder of policy documents, contracts, and records, it turns the contents into an organized collection with clear file names, ready for regulatory review. A typical starting point is a folder of 100+ documents with names like "policy_v2_final.docx" and "scan0042.pdf" that has to be put in order before the auditors arrive.